**`hooks`, `statusLine`, and switches in the console's Claude Code JSON**

`hooks` and `statusLine` apply from the JSON on the Enterprise Admin Console's **Claude Code** page with any value that `managed-settings.json` takes. They run commands on the developer's computer, apply only on a computer that accepts the organization's commands, and require Claude Code 2.1.336 or later. `allowManagedHooksOnly` and `disableAllHooks` apply when they're `true`. So do switches such as `disableWorkflows`, `disableBundledSkills`, `disableSkillShellExecution`, and `disableClaudeAiConnectors`.

```json
{
  "allowManagedHooksOnly": true,
  "disableWorkflows": true,
  "disableBundledSkills": true
}
```